**Scripts listed in `run-checks.md`**

`run-checks.md`, an example Claude Code plugin command in the plugin-dev plugin's command-development skill (anthropics/claude-plugins-official), lists four scripts for production and two for non-production environments. Each is written as inline bash and sits in `${CLAUDE_PLUGIN_ROOT}/scripts/`, where the variable is the portable path to the plugin.

```markdown
**For production environment:**
- Full test suite: !`bash ${CLAUDE_PLUGIN_ROOT}/scripts/test-full.sh`
- Security scan: !`bash ${CLAUDE_PLUGIN_ROOT}/scripts/security-scan.sh`
- Performance audit: !`bash ${CLAUDE_PLUGIN_ROOT}/scripts/perf-check.sh`
- Compliance check: !`bash ${CLAUDE_PLUGIN_ROOT}/scripts/compliance.sh`

**For non-production environments:**
- Basic tests: !`bash ${CLAUDE_PLUGIN_ROOT}/scripts/test-basic.sh`
- Quick lint: !`bash ${CLAUDE_PLUGIN_ROOT}/scripts/lint.sh`
```